# Questions from first-time Claude plugin authors

A Claude plugin packages skills, MCP connectors, commands, and agents in one folder. These questions come up when building a first one.

**I only want a plugin for myself. Must I write the files?**
No. "Create a plugin with Claude" builds a plugin from a conversation, and it suits someone who wants a plugin for personal use without authoring files.

**My `SKILL.md` is getting long. Where can the detail go?**
Into supporting files in the skill's folder. Code goes in `scripts/`; templates, images, and data files go in `assets/`; documentation for Claude to read when needed goes in `references/`.

**Is placing a file in `references/` enough?**
Mention it in `SKILL.md` too, so that Claude knows when to load it. For a list of expense categories, the instruction could be "Pick the category from `references/categories.md`".

**How do I write the path to a script?**
Keep the script in a `scripts/` folder next to `SKILL.md` and give its path under `${CLAUDE_SKILL_DIR}`:

```
python3 ${CLAUDE_SKILL_DIR}/scripts/total.py receipts.csv
```

**My plugin lists a remote MCP server in `.mcp.json`. How do users get connected?**
That depends on the app. People on claude.ai and in Cowork find the entry under **Connectors** on the plugin's page, where each of them adds or connects it and signs in through your server's OAuth flow. In Claude Code, the server loads with the plugin.

**Can I put my API key in `.mcp.json`?**
No. Every person who installs the plugin receives its files, so API keys and other secrets stay out of it.